# Worked example: starting an agent with no subagents

Suppose a developer is about to build an agent and finds the single agent loop kit at anthropics/single-agent-loop-kit. The kit exists to fold subagents into one main loop, and she has none. Its README tells someone in her position that the kit is not needed: she should start with one loop, read `reference_loop/loop.py`, and add tools and skills as testing shows they are needed.

She opens that file, a small single agent loop meant to be read and copied from. Four of its behaviours were changed after the kit's two real-model runs and were checked offline only, so she notes them before copying:

- When a tool writes, a write gate is required.
- Tokens spent by subagents count against the budget.
- There is a cap on a batch of tool calls.
- If the verifier, which is optional in this loop, rejects an answer twice, that answer is withheld.

Her testing later shows that the agent needs a skill. The kit's own steps hand skill work to two existing Claude Code commands. `/skill-creator` handles drafting and auditing, and she installs it first:

```
/plugin install skill-creator@claude-plugins-official
```

After several skills have accumulated, she turns to the second command, which reports what each skill costs and how often it is used:

```
/skill-doctor
```